Mei, a site reliability engineer at a ticketing startup, knows that some Anthropic features are switched on by a value in a request header. She is about to list her organization's notification endpoints from Terraform and asks whether she must add that value herself.

She doesn't need to. The `anthropic_beta_organization_webhooks` data source in the Anthropic Terraform provider always sends `webhooks-2026-10-07` in the `anthropic-beta` header. The header also carries whatever the provider's own `betas` setting contains.

The data source has an optional `betas` argument, a List of String, for further values. Anything Mei places there is sent in addition to `webhooks-2026-10-07` and the provider's `betas`; it does not replace them. With no extra values to send, she can leave the argument out. The provider is public beta software, and breaking changes may require configuration updates.